**Q: New to this. Is there a setting that makes Claude produce output faster?**

Yes, the `speed` parameter. In the Claude API's beta Messages API (`POST /v1/messages`), `speed` sets the inference speed mode for a request and takes `"standard"` or `"fast"`. The `"fast"` value enables high output-tokens-per-second inference, known as fast mode:

```json
{"speed": "fast"}
```

Some models require a beta header when `speed` is `"fast"`. For those models, add `fast-mode-2026-02-01` to the `anthropic-beta` header:

```
anthropic-beta: fast-mode-2026-02-01
```

The header requirement is model-specific, so confirm whether it applies to the model you're calling. The parameter itself is optional and also accepts `null`.